Halfway through a build step, Kofi's code-migration agent lost its sandbox, and a generic storage-attachment failure followed. He wonders whether to retry or start over. The session runs on Claude Managed Agents on Amazon Bedrock (beta API), and its `session.error` event has the type `s3_mount_error`, which reports a failed mount with no more specific type.

For this error `retry_status` is always `exhausted`, so the next move is his. If there is a cause to fix, he fixes it. He then sends a new message, which makes the session attempt the mounts and copies again. He does not resend earlier messages, since the session keeps those it already accepted.

Kofi's case has one further step. The sandbox stopped while a tool call was running, so if the retry fails as well, he creates a new session.